**Guaranteeing that an operator sees each tool call first**

*I've been running agents for a while, and for this one I want an operator to okay every single action. I was going to pick `auto`, since it can ask me. Sound right?*

Pick `always_ask` instead. Among the three permission policies in Claude Managed Agents (beta), it is the one that holds each tool call until you approve it. Asking you is only one of the outcomes under `auto`: the server may also deny a call or allow it, and an allowed call can run with nobody approving it. Since your requirement is a person's approval on every call, set this on the toolset entry:

```python
"default_config": {"permission_policy": {"type": "always_ask"}}
```